The stolen backup drive at a film post-production house held more than one secret. The team has already revoked its keys, removed its connectors, archived Claude's link to the render queue, and told Anthropic. A private key was on that drive too.

After the archive steps for an MCP tunnel marked "This is a beta tunnel" in claude.ai, the team follows the first remaining case that applies. A private key, cluster, or host that could be exposed each counts as a case for the compromised MCP tunnel response, so the drive puts the studio there. That response also covers an Owner's account that could be exposed. Had no key, cluster, or host been at risk, and only an Owner's account, the work would be to secure that account and check each tunnel.